**Q: Someone said I can just ask Anthropic's HR Plugin a benefits question in plain English, without a slash command. True?**

True. The HR Plugin includes a skill called `employee-handbook`, and skills are domain knowledge that Claude uses automatically when relevant. This one answers questions about company policies, benefits and procedures. A natural question is enough to trigger it:

```
What's our parental leave policy?
```

When that happens, `employee-handbook` searches your connected knowledge base for the answer. If you prefer an explicit workflow, Anthropic's HR Plugin also has the `/policy-lookup` command, which finds and explains company policies.